A maintainer of an open-source VPN daemon wonders which parts of his code would hurt most if they held a defect.

The Early Reachability Audit, a stage of the Claude Security plugin's attack-surface-analysis skill, calls a path sensitive when a defect there would be high-consequence. The qualifying properties are:

- parsing or decoding attacker-controlled input (protocol messages, certificates, compressed payloads, file formats)
- cryptographic operations on attacker-supplied material
- memory allocation or indexing driven by attacker-controlled lengths and counts
- credential handling and the authentication decision itself
- session or connection state mutation that persists across messages
- privilege operations, process creation or filesystem access influenced by the input
- execution inside the most privileged process rather than a sandboxed or privilege-separated child

Claude is told to record which properties each path has, together with the code that shows it, so the maintainer can check every label against his own files.